**The last clip of my QuickDesign promo barely moves. The reference has the person lying back, totally relaxed. What went wrong?**

You used what the QuickDesign UGC video pipeline calls a "still life" reference for the closer, the final segment. When the reference shows the subject already in the final pose (lying down, fully relaxed, hands at sides), Seedance 2.0 reference-to-video has nowhere to go, and the pipeline document says it produces 11 seconds of frozen output. The fix has two parts. Use an action-loaded reference image that catches the subject mid-gesture, and write the segment's action line with motion verbs. According to the document, that combination gives the closer life.